**Q: If I change models halfway through a Claude Code session, I lose the chat and have to re-explain everything, right? That's why I've never switched.**

That's not the case. Switching models in Claude Code does not clear the conversation, so you can change mid-session with `/model` and keep your history. If you work out a plan with Opus and then move to Sonnet to carry it out, Sonnet still sees everything Opus produced, and you don't need to paste the plan in again.

The same is true of `/model opusplan`, the built-in option that uses Opus while planning and Sonnet for execution. The command that does wipe chat history is `/clear`, and it cannot be undone.